**Q: I assumed Claude replies with either text or a tool call, never both. My Bedrock response seems to have two things in it. Is something wrong?**

Nothing is wrong. When Claude on Amazon Bedrock wants to use a tool, the assistant message it returns holds multiple content parts rather than plain text alone.

One is a Text part, a human-readable explanation. For a question about the time it might read: "I can help you find out the current time. Let me find that information for you". The other is a `toolUse` part, which is structured data that tells your application which tool to run and what arguments to give it, for example calling `get_current_datetime` with `date_format` set to `%H:%M:%S`.

Write your handling code to treat the message content as a list of parts instead of a single string.